**An old tutorial uses `computer_20250124`. Of the models that version targets, is anything still alive on Anthropic's own platforms?**

One of the five is: Claude Haiku 4.5. The `computer_20250124` version of the computer use tool, a beta that needs the `computer-use-2025-01-24` header on every request, is paired with Claude Opus 4, Claude Opus 4.1, Claude Sonnet 4, Claude Sonnet 4.5, and Claude Haiku 4.5. The two Opus models and the two Sonnet models are retired on Anthropic-operated platforms.

Partner-operated platforms decide their own retirement schedules, so the picture may differ there. Before moving to a model such as Claude Opus 5.6, which accepts `computer_toolset_20260801` but not this version, upgrade the integration to the toolset.